**Missing token, failing token: the non-streaming retry still goes ahead**

Two token problems might seem able to block a fallback after a Claude refusal, and on non-streaming calls neither does. If the refusal came with no credit token, the Claude SDK retries it anyway. If a token was sent and it fails, the retry isn't failed on that account. The first behavior is how the beta client-side refusal fallback middleware treats all non-streaming refusals, and the second comes from sending the token with `mode: "best_effort"`.